**Success with two drops, or a 400**

The same third request can succeed or fail. In a three-turn `claude-opus-5-6` session on the Claude API, introducing a `system` prompt only at turn three invalidates the earlier thinking at `messages.1.content.0` and `messages.3.content.0` (fewer blocks if a turn had no thinking). One outcome is a response whose `input_transformations` lists them as `thinking_dropped` with reason `prefix_binding_mismatch`; the other is the 400 error about a block bound to a different conversation. Under the `thinking-binding-controls-2026-08-01` beta header, you get them from `"drop_block"` and `"error"` respectively, the values of `prefix_mismatch_behavior`.